**Decision guide: does the Krisp plugin fit what you want from Claude?**

Krisp is a Claude Marketplace plugin, listed on claude.com, that supplies Claude with meeting context drawn from transcripts and notes. The questions below compare a need against what its listing states.

**Is the information you want in your meetings?** Krisp's listing describes connecting a user's meeting history to AI tools. Transcripts and notes are the forms of meeting context it names, so the plugin is relevant when the answer you are after was discussed in a meeting.

**Are you trying to recover a decision, a task or the surrounding discussion?** According to the listing, the point of the connection is that past decisions, action items and conversation context become easy to find and use. Someone trying to recall what a team agreed on, or which follow-up tasks came out of a call, is asking for the kind of content the listing describes.

**Do the tools match the job?** Tools are the named operations a plugin offers, and Krisp has seven. Three of them name meetings or action items directly: `search_meetings`, `list_upcoming_meetings` and `list_action_items`. The remaining four are `list_activities`, `get_multiple_documents`, `get_user_preferences` and `date_time`. The Marketplace entry presents these seven as names, without a description of each.

When the answers line up with your need, the Krisp page at claude.com/marketplace/plugins/krisp has an "Add to Claude" button.